**Making "Finance" appear in a Claude smart report filter**

The filter for a smart report shows exactly the text that the identity provider sends over SCIM. A department sent as "Finance" is listed as "Finance," and one sent as a code is listed as that code, so choose a code only when it should be visible. For a Claude Enterprise organization, the department value goes in `urn:ietf:params:scim:schemas:extension:enterprise:2.0:User:department` and the cost center value goes in `urn:ietf:params:scim:schemas:extension:enterprise:2.0:User:costCenter`. Both paths belong to the SCIM enterprise extension.